A site reliability engineer wants her team's Zoom integration to log how close it is to being throttled, so that trouble shows up before requests begin to fail.

Zoom reports this on every call. According to the rate-limits reference in the Zoom Plugin, a partner-built Claude plugin in Anthropic's knowledge-work-plugins repository, every Zoom API response includes four headers. `X-RateLimit-Category` names the endpoint's category: Light, Medium, Heavy or Resource-intensive. `X-RateLimit-Type` is `QPS` for a per-second limit or `Daily-limit`. `X-RateLimit-Limit` is the maximum number of requests in the current window, and `X-RateLimit-Remaining` is how many are left in it. A normal response looks like this:

```
X-RateLimit-Category: Medium
X-RateLimit-Type: QPS
X-RateLimit-Limit: 60
X-RateLimit-Remaining: 55
```

Here a Medium endpoint has 55 of 60 per-second requests left. She can log all four values and compare remaining against limit to see her headroom.